The author of a terminal app for debugging build failures wrote a stream handler that collects small fragments of each content block and joins them. For the guidance that a stronger model gives mid-response, the buffer always ends up empty.

With the advisor tool (beta) on the Messages API, a faster executor model consults an advisor model, and the advisor's result isn't sent in pieces. When the call completes, the `advisor_tool_result` block arrives fully formed in a single `content_block_start` event, with no deltas. The handler should read the block directly from that event. Executor output then resumes streaming.

A `message_delta` event follows, carrying the updated `usage.iterations` array, which now reflects the advisor's token counts. If the app displays running token usage in its status bar, that event is where the advisor's numbers appear.